The readable point of a prompt cache entry on the Claude API is the moment the response that creates it begins streaming. Prompt caching stores the rendered prefix up to a `cache_control` breakpoint so that later requests with the same bytes can reuse it. While the first request is still writing that entry and has not started to stream, other requests cannot read it, even when their prefix matches exactly. The first response does not have to finish before reads become possible.